**Building an admin page that shows recent Claude Managed Agents dreams. What order do they come in, and can I ask for 500 per page?**

They arrive newest first, and 500 is over the cap. The list call for dreams (research preview jobs that reorganize a memory store using past sessions) returns the workspace's non-archived dreams. Its `limit` parameter defaults to 20 and has a maximum of 100. To go beyond one page, paginate with the `page` cursor; in C# and Go the two parameters are `Limit` and `Page`.

This Python example prints each dream's ID and status:

```python
for listed_dream in client.beta.dreams.list(limit=20):
    print(listed_dream.id, listed_dream.status)
```

If your admin page should also show archived dreams, set `include_archived` to `true`.